**Does my Terraform config show everything I lose when I remove a Claude Tag channel?**

I've read the plan carefully and saved a copy of the HCL for our Slack channel. Is that a full picture of what gets deleted?

**Answer:** It isn't. Removing a channel from Claude Tag also deletes configuration that Terraform doesn't show, and the channel's list of plugins is one example. Look at the channel in claude.ai before you destroy the `anthropic_beta_claude_tag_slack_channel` resource, meaning before the apply that follows deleting its block.

Do the check beforehand because the removal is permanent, and it also takes the channel's settings, sessions, and memory with it. These Terraform resources use the Claude Tag API, which is in beta and offered only to Claude Enterprise organizations.